A bookkeeper, Anjali, wants Claude to remember that she shares her home office with her sister. A coworker told her to look under Settings > Your Claude, but Anjali's app has the older Settings layout, where Memory appears under Capabilities.

Finding Memory in Settings > Capabilities means that Anjali has the legacy memory experience, which a small number of Claude users still have. In this older layout she goes to Settings > Capabilities, clicks "View and manage memory," and adds the information as an edit. This is also the route to use when an import from another AI provider didn't keep something, since Claude's memory is built around work-related topics and may not retain unrelated personal details. Her coworker's path belongs to the updated layout, where a legacy user selects "Open" or "Manage" next to Claude's memory.